The lbo-model skill in the model-builder plugin of Anthropic's financial-services GitHub repository checks every data cell of an LBO (Leveraged Buyout) sensitivity table. Each must contain a formula rather than a hardcoded number, each must show a different value, and values must move in the expected direction, so that a higher exit multiple gives a higher IRR, for example. When all cells show the same value, the skill's diagnosis is that the formula isn't varying with the inputs and needs mixed references such as `$A5` and `B$4`.